`batch.ID` is the identifier of a Claude message batch in the Anthropic C# SDK. It is a property of the object that `client.Messages.Batches.Create` returns. Two later calls take it as their argument: `client.Messages.Batches.Retrieve`, which fetches the batch again, and `client.Messages.Batches.ResultsStreaming`, which delivers its results. It differs from `CustomID`, which labels one request within the batch.

```csharp
batch = await client.Messages.Batches.Retrieve(batch.ID);

await foreach (var item in client.Messages.Batches.ResultsStreaming(batch.ID))
{
    Console.WriteLine(item.CustomID);
}
```